A client that reads a Managed Agents session thread on Amazon Bedrock (beta, Claude API) builds its URL from three values: an AWS Region, a session ID and a thread ID. The Region completes the host `bedrock.$AWS_REGION.amazonaws.com`, and the two IDs complete the path, which gives `https://bedrock.$AWS_REGION.amazonaws.com/anthropic/v1/sessions/$SESSION_ID/threads/$THREAD_ID`. A GET request to that address calls the Get Session Thread (Amazon Bedrock) endpoint.